"Do not browse the internet" sits in capital letters in the system prompt of an agent that renames variables in a greenhouse sensor project. The developer would rather have a real switch than a plea. In Managed Agents on Claude Platform, the agent toolset includes two web tools, `web_fetch` and `web_search`, and each can be disabled in configuration when the agent is created with `client.Beta.Agents.New`.

With the Go SDK, the switches go in `Configs`, the toolset's slice of per-tool settings. Each tool gets its own entry, so turning off both takes two.

```go
OfAgentToolset20260401: &anthropic.BetaManagedAgentsAgentToolset20260401Params{
    Configs: []anthropic.BetaManagedAgentsAgentToolConfigParamsUnion{
        {OfWebFetch: &anthropic.BetaManagedAgentsWebFetchToolConfigParams{Enabled: anthropic.Bool(false)}},
        {OfWebSearch: &anthropic.BetaManagedAgentsWebSearchToolConfigParams{Enabled: anthropic.Bool(false)}},
    },
},
```

This value belongs in an `anthropic.BetaAgentNewParamsToolUnion` inside the agent's `Tools`. Renaming variables needs nothing online, and the web tools should be on only when the described job needs the web.